A university with a legitimate reason to access data in Claude for Education has to ask for it, since the default configuration leaves Thumbs Feedback, the Audit Log and Primary Owner Data Exports switched off. The request comes from the Primary Owner, who manages the organization's accounts and their data, and it goes to Anthropic support.